# Questions and answers: reading `/status` in Claude Code under the Enterprise Admin Console

A developer who is signed in to an organization can start `claude` and run `/status` to see how the organization's Enterprise Admin Console settings affect Claude Code. The rows to check depend on what the administrator configured.

**How can I tell that the cloud provider came from the console?**
Read the end of the **API provider** row. After the provider's name, it finishes with `(chosen by your organization)`.

**Where does a base URL for the provider appear?**
If the organization set one, its address is in the **Bedrock base URL** row, or in the equivalent row when the cloud provider is a different one.

**Which row confirms the developer's second sign-in?**
When developers sign in through the organization's identity provider, **Gateway sign-in** lists the developer's sign-in name and the identity provider's host. When Claude Code itself signs developers in to the cloud provider, **Google Cloud sign-in** or **Microsoft Foundry sign-in** reads `signed in`.

**Can a developer see where the organization's telemetry goes?**
Yes, if the administrator filled in **OTLP endpoint**. The **Telemetry** row then displays the collector's host, marked `(set by your organization)`, and the content that Claude Code sends.

**There is no Managed settings (remote) row. Is something wrong?**
No. **Managed settings (remote)** shows up only when Claude Code has something to report. It can explain the cause of a problem, name JSON settings that were ignored, name the settings that run commands that were taken from the JSON, note that **Allow local MCP servers** is off, or state that the connection `isn't used` and why.